In the Anthropic Rust SDK, `client.beta()` is the entry point for Claude Managed Agents, a beta feature of Claude Platform. Each resource hangs off it, with `client.beta().agents()` for agents and `client.beta().environments()` for environments. Every one of these methods attaches its own beta header to the request, which leaves the calling code with no header to configure.

```rust
let agent_id = client.beta().agents().create(params).await?.id;
```